`base_url` is one of five Anthropic Terraform provider arguments that you can't use on Claude Managed Agents on Amazon Bedrock. The other four are `organization_id`, `profile`, `api_key` and `auth_token`. A block with `platform = "bedrock"` works from `aws_region`, `aws_account_id` and an optional `workspace_id` instead, and it authenticates with AWS credentials. Note that `aws_profile` is a different argument from `profile`, and it does apply on this platform as a source of AWS credentials.